**When is it worth isolating an agent from filesystem settings?**

*We've run Claude Agent SDK agents on our laptops for months with the defaults. Now one is going into our build pipeline and another into production. Should anything change?*

Yes, consider isolating both. By default the SDK loads user, project, and local settings, CLAUDE.md files, and custom commands. Isolation matters most in CI/CD pipelines, deployed applications, test environments, and multi-tenant systems, where local customizations shouldn't leak in. Pass `settingSources: []` in TypeScript or `setting_sources=[]` in Python.

Two cautions apply. The Python SDK through version 0.1.59 treated the empty list like an omitted option, so upgrade beyond that release first. In either language, some inputs sit outside this option and are read even with an empty list.